The effort test, a product-market fit litmus test in Anthropic's Founder's Playbook, looks at how much work it takes to keep users. Before product-market fit, retention requires constant intervention: frequent outreach, incentives, personal follow-up and heroic founder energy. After product-market fit, the product starts doing that work on its own. The guide says that when things begin pulling instead of pushing, the shift is one of the clearest signals that something real has changed.